In her first week on a corporate legal team, a new hire is handed a folder of old memos and told to read them until she absorbs how the group writes. Her manager wonders whether there could be a quicker way to pass this on.

Mark Pike, Associate General Counsel at Anthropic, envisioned one in the company's December 8, 2025 article on its legal team. He pictured a future in which new lawyers inherit their team's accumulated knowledge through prompt libraries and skills, a skill being a file of instructions and resources that Claude loads when relevant. Instead of reading old memos to learn the house style, a new hire could invoke a skill that teaches Claude to write like the team's product lawyer, or to format board minutes the way the corporate group prefers. Pike presented this as a vision of the future, not as current practice.